**Where on a Windows PC does Claude for M365 keep its data, and how do I recognize the folders?**

Look under `%LOCALAPPDATA%\Microsoft\Office\16.0\Wef\webview2` for folders whose names start with `https_pivot.claude.ai_0`. This PowerShell command finds them:

```powershell
Get-ChildItem -Recurse -Depth 8 -Directory -Force "$env:LOCALAPPDATA\Microsoft\Office\16.0\Wef\webview2" |
  Where-Object Name -like 'https_pivot.claude.ai_0*'
```

A store comes in one of two formats. The older format is a pair of folders, one ending in `.indexeddb.leveldb` and one ending in `.indexeddb.blob`, which holds attachments. The WebView2 runtime may use the newer format instead, which is a single folder named exactly `https_pivot.claude.ai_0` inside an `IndexedDB` folder. Names ending in `.bak` also show up if the store restore steps were run on that PC before.